# Troubleshooting: a replayed thinking block was dropped or rejected

**Applies to:** Claude API conversations that resend signed `thinking` blocks, particularly on Claude Fable 5.1, Claude Opus 5.5 and Claude Sonnet 5.5. Turn on the preserved-thinking beta header, then match what you see to a cause.

**A 400, a `prefix_binding_mismatch` drop, or a `thinking_mismatch_allowed` entry.** The history before the block was edited, which fails the prefix check. All three models run this check identically, and `prefix_mismatch_behavior` decides the result:

| Setting | Result of an edited history |
|---|---|
| `"error"` | 400 |
| `"drop_block"` | `prefix_binding_mismatch` drop |
| unset | `thinking_mismatch_allowed` entry |

**The reason is `model_binding_mismatch`.**

```
{"type": "thinking_dropped", "reason": "model_binding_mismatch", "path": ...}
```

The model serving this request cannot read the block, as when Claude Opus 5 receives Claude Fable 5.1's thinking. One entry appears per dropped block. Choosing `"error"` does not turn this into a failure: as of 2026-09-03, both modes return 200. Do not look for the diagnosis header here, because only the prefix check uses it.

**The reason is `organization_binding_mismatch`.**

```
{"type": "thinking_dropped", "reason": "organization_binding_mismatch", "path": ...}
```

A Claude Sonnet 5.5 block was sent by an account that neither produced it nor is linked to the account that did. The block is removed before the model sees it, and the request succeeds. Blocks from earlier models are unaffected. Changing `prefix_mismatch_behavior` does nothing, since the cause is routing between accounts and no history was edited. Check which account sends each turn. This entry is reported on the Claude API and Google Cloud Vertex AI.

**No report at all after moving Claude Sonnet 5.5 history between accounts.** Confirm that the beta header was sent. The cross-account drop is silent without it.